Cloud sessions, Code Review, plugin marketplaces, and Claude Security (a public beta for Enterprise plans) all keep working on a GitHub Enterprise Server instance whose Claude Code GitHub App lacks merge queue access. A Team or Enterprise organization whose instance doesn't provide the Merge queues permission or the `merge_group` event therefore builds the app through the manual setup and leaves out both items.